**Before upload and after upload: two rounds of checks for a Claude skill**

Anthropic's Complete Guide to Building Skills for Claude splits the validation of a finished skill around the moment of upload. Both rounds look at triggering, meaning whether the skill activates for a request.

| | Before upload | After upload |
|---|---|---|
| Triggering | Test on obvious tasks and paraphrased requests; verify no trigger on unrelated topics | Monitor for under-triggering and over-triggering |
| Evidence | Functional tests pass; tool integration works (if applicable) | Real conversations and user feedback |
| Work on the files | Compress the skill as a .zip file | Iterate on description and instructions; update the version in metadata |

The version update happens in the YAML frontmatter of `SKILL.md`, inside `metadata`, an optional field for custom values:

```yaml
metadata: # Optional: Custom fields
  author: Company Name
  version: 1.0.0
```

The guide's sample `metadata` also shows `mcp-server`, `category`, `tags`, `documentation` and `support`. Two other optional fields sit beside it. `license` names a license for an open-source skill, such as MIT. `allowed-tools` restricts tool access, with a value like `"Bash(python:*) Bash(npm:*) WebFetch"`.

Either round may turn up something the builder cannot resolve, and the guide routes help by type. Bugs are reported through GitHub Issues at anthropics/skills/issues, part of the public anthropics/skills repository of customizable Anthropic-created skills. A report should state the skill name, the error message and the steps to reproduce. General technical questions belong in the community forums at the Claude Developers Discord.